Two weeks before a release, a sales director asks the engineering manager at a logistics company to slip one more report into the shipment dashboard. The date is fixed and nothing is being dropped. The manager needs a fair rule to answer with. Anthropic's product-management plugin has one in its write-spec skill, among the techniques for preventing scope creep: require that any scope addition comes with a scope removal or a timeline extension. The reason shows in the skill's list of warning signs, which includes stakeholders adding requirements without removing anything and "small" additions accumulating into a significantly larger project. Applied here, the manager offers two choices. The new report can go in if something else of the planned work comes out, or it can go in if the launch date moves.